# Checklist: moving a Ruby call onto `client.beta`

Beta features of the Claude API are switched on by name. In the Anthropic Ruby SDK those names go in the `betas:` argument, which is valid only on `client.beta` methods. The non-beta path, `client.messages.create`, does not take it.

**1. Change the method.** Replace `client.messages.create` with `client.beta.messages.create` before you add `betas:`.

**2. For a task budget, add both the setting and the beta name.** A task budget is a token total given inside `output_config`. It is in beta under `task-budgets-2026-03-13`. With Claude Opus 5.6:

```ruby
response = client.beta.messages.create(
  model: :"claude-opus-5-6",
  max_tokens: 16000,
  output_config: { task_budget: { type: :tokens, total: 64_000 } },
  tools: [...],
  messages: [...],
  betas: ["task-budgets-2026-03-13"]
)
```

**3. For Claude Fable 5.2, add refusal fallbacks.** A fallback names another model to use when a request is refused. Nothing happens automatically: if no fallback is configured, the refused request just stops. That is why new `claude-fable-5-2` code should carry the server-side `fallbacks` parameter as a matter of course. It goes on the beta messages call together with the beta header `server-side-fallback-2026-07-01`:

```ruby
response = client.beta.messages.create(
  model: :"claude-fable-5-2",
  max_tokens: 16000,
  messages: [...],
  fallbacks: [{model: "claude-opus-4-8"}],
  betas: ["server-side-fallback-2026-07-01"]
)
```

**4. Check the provider.** Step 3 assumes server-side fallback support. Where a provider lacks it, `fallbacks` is left out and the SDK's retry middleware, `Anthropic::BetaRefusalFallbackMiddleware`, does the job.

**5. Match each setting to its beta name.** `task_budget` pairs with `task-budgets-2026-03-13`, and `fallbacks` pairs with `server-side-fallback-2026-07-01`.